One click enables the Compliance API for your organization and for every other eligible organization linked to your Verification Portal profile. It is the same click that accepts the terms of the Enterprise Frontier Safeguards beta on Claude Platform. You make it either on the **Enterprise Frontier Safeguards** card of the Claude Console's Programs page (https://platform.claude.com/settings/programs) or, if that card lacks the option, in the Verification Portal (https://portal.anthropic.com) once you have signed in and selected the organization. In both places the button reads **Accept terms**.